Two versions of an escape-room hint generator share one backup model, which has no quick-reply option, and neither says anything about the backup's speed. When Claude declines a prompt, the web version recovers and the desktop version shows a 400 error.

Both send fast mode requests (`speed: "fast"`), but they fall back differently. The web version uses server-side fallback, where the Claude API runs the backup attempt. An entry with no `speed` there runs fast only where fast mode is available and has room, so this attempt runs at standard speed.

The desktop version uses client-side fallback through the SDK's refusal fallback middleware. There, an entry that omits `speed` retries at `"fast"`, and a model without fast mode answers with a 400 error. The fix is to set `speed` to `null` on each client-side entry, as in this Python form:

```python
{"model": model, "speed": None}
```